**Admin API key rejected on Compliance API directory calls**

When a request for organizations, users, roles, groups, or effective settings in the Claude Compliance API returns 403 Forbidden, check the key's prefix. A key beginning `sk-ant-admin01-...` is an Admin API key, which these endpoints refuse. The credential they require begins `sk-ant-api01-...` and is called a Compliance Access Key. Provision it in claude.ai, or at admin.claude.com for a parent organization that is enrolled in Centralized Management.